**I ran the empty-patch loop once and it got to the end, though a few lines look different from the rest. Am I clear to update the CRDs for our self-hosted Claude Managed Agents move to Agent Sandbox `v1beta1` on GKE?**

Not yet. That loop sends this patch to every sandbox, sandbox claim, sandbox template and warm pool in the cluster, so that each is stored as `v1beta1`:

```bash
kubectl -n "$namespace" patch "$type" "$name" --type=merge -p '{}'
```

You're finished only when every output line ends in `patched (no change)`. Fix the cause of any refused patch and run the loop again.

Until then, leave `storedVersions` on the custom resource definitions (CRDs) alone. Kubernetes doesn't check that the re-store finished, and after `v1alpha1` is gone, a missed object can't be read or deleted.